`multimodal_embed()` is the method for Voyage AI by MongoDB's multimodal embedding models, taking the place of `embed()`. Two models use it, both with a 32,000-token context length. `voyage-multimodal-3.5` vectorizes interleaved text, images, and videos at 256, 512, 1024 (default), or 2048 dimensions. The previous-generation `voyage-multimodal-3` vectorizes interleaved text and content-rich images, such as screenshots of PDFs, slides, tables, and figures, at 1024 dimensions only. Voyage AI is a third-party provider for Claude applications, as Anthropic offers no embedding model.